# Skills and plugins: three additions in Claude Code 2.1.352

Claude Code 2.1.352 made additions that affect what a skill produces, which copy of a plugin users run, and which names appear in telemetry.

**What a skill produces.** The `/claude-api` skill now covers Rust. When the project is written in Rust, Claude uses the Anthropic SDK for Rust, where it earlier suggested cURL.

**Which copy users run.** An organization may keep a vetted copy of a plugin in a marketplace that it manages. The managed setting `pluginRedirects` moves users from the original plugin to that copy. Two things carry over: the plugin's enabled state and its non-secret options. A user who had the plugin enabled has the vetted copy enabled after the move.

**Which names are logged.** `OTEL_LOG_TOOL_NAMES` logs MCP, skill and plugin names in three kinds of OpenTelemetry event:

- tool events
- `skill_activated` events
- `plugin_loaded` events

It logs the names without tool inputs.

| Addition | Kind | Effect |
|---|---|---|
| Rust in `/claude-api` | Skill content | The Anthropic SDK for Rust replaces cURL suggestions in Rust projects |
| `pluginRedirects` | Managed setting | Users move to a vetted copy in the organization's marketplace |
| `OTEL_LOG_TOOL_NAMES` | OpenTelemetry logging | MCP, skill and plugin names are logged, and tool inputs are not |